**Does Spotify Ads by Markifact cover the task? A decision guide**

An advertiser who works in Claude and runs Spotify Ads can check a planned task against what Markifact's listing in the Claude marketplace says about its plugin, Spotify Ads by Markifact. The plugin works through what the listing calls Markifact's Spotify Ads MCP, and it is presented as a way to create, manage and report on Spotify Ads in Claude.

**If the task is launching something new:** the listing says the MCP builds campaigns and ad sets, along with ads in carousel, display, video and audio formats. An advertiser who wants a video ad and an audio ad is asking for two of the four formats named.

**If the task is adjusting spend or reach:** budgets, targeting and audiences are the three things the listing says the Spotify Ads MCP manages. Changing a budget falls here, as does revising an audience.

**If the task is reviewing results:** pulling reports is a listed capability of the MCP.

**If the advertiser wants changes applied with no review step:** that does not match the plugin as described. According to the listing, each change is held until the user approves it, whether it is a newly built ad set or an edit to targeting.

| Task | What the listing says the MCP does |
|---|---|
| Campaigns, ad sets, ads | Builds them |
| Budgets, targeting, audiences | Manages them |
| Reports | Pulls them |
| Any change | Waits for the user's approval |